**Two gaps when looking for connector activity in Claude Science**

Connector (MCP server) activity in a Claude Science transcript can be invisible for two reasons when read through the Compliance API local session messages endpoint, a Claude Enterprise feature. First, the output of a connector reaches the `tool_result` only if the code run by the `repl` tool printed it. Second, the call itself sits inside that code, and a long script may be cut at the default 10,000 bytes before the call is reached. The second gap is addressed by requesting the server maximum with `tool_use_input_max_bytes=-1`.